**Is top-level `usage` enough for cost tracking with the advisor tool?**

*Our dashboard has always read `usage.input_tokens` and `usage.output_tokens`. I figure those already include whatever the advisor consumed, right?*

They don't. When a Messages API request uses the beta advisor tool, the top-level `usage` fields count only the tokens of the executor, the model performing the task. The advisor model is billed at another rate, so its tokens stay out of those totals.

As an example, a response can report 531 top-level `output_tokens`, made up of executor iterations of 89 and 442, while an advisor iteration produced another 1,612 tokens. Build the dashboard on `usage.iterations`, which breaks usage down per iteration and marks advisor entries with `type: "advisor_message"`.